**Chatty question, sorry. My Claude Managed Agents setup has a coordinator handing work to a reviewer and a tester, and sometimes one of them wants something from my backend. Where am I supposed to hear about that?**

Listen on the primary thread, which is the session-level event stream at `/v1/sessions/{session_id}/events/stream`. In the Managed Agents beta, each subagent works in its own session thread, but when it needs your client, the server cross-posts the event to the primary thread. The event's `session_thread_id` tells you which thread it came from. This covers permission to run a tool call and the result of a custom tool. A call needs your permission under the `always_ask` policy, or under `auto` when the server reaches no determination.